Lot descriptions for an antiques auction house come from Claude, reached in PHP through a provider that lacks server-side refusal fallback. The developer maintains a hand-rolled wrapper that spots a declined response, swaps the model name and sends the request again.

The Anthropic PHP SDK can do that job. `RefusalFallbackMiddleware`, in `Anthropic\Lib\Middleware`, is set on the client through its `requestOptions` argument:

```php
requestOptions: ['middleware' => [
    new RefusalFallbackMiddleware([['model' => 'claude-opus-4-8']]),
]]
```

From then on, the SDK retries refused `->beta->messages` calls on the fallback model, so the descriptions need to go through that beta call. The model ID must be the one that the provider uses, and each conversation gets one `new BetaFallbackState()`, passed as `requestOptions: ['fallbackState' => $state]`.

The wrapper stays necessary in two cases: on `MantleClient` (Amazon Bedrock) and `Foundry\Client` (Microsoft Foundry), the retry is hand-written.